For some Claude Tag Bundles, claude.ai is the only place to make changes. An Enterprise Admin API key with the `write:claude_tag` scope can't modify them through the Claude Tag API, the beta offered to Claude Enterprise organizations only, so allowing or blocking a host in one of them happens in claude.ai. An example of these Bundles that the API can't change is the one attached by an on-call setup.